**Upgrading the Claude web search tool version changes its default eligibility**

*Bumping my search tool to `web_search_20260209` is just a version change, right? Same data handling?*

Not by default. In the Claude Messages API, the web search tool is eligible for zero data retention (ZDR) and HIPAA readiness, but `web_search_20260209` and later versions use dynamic filtering unless you disable it. Dynamic filtering relies on code execution and is ineligible for Legacy ZDR, Enterprise Frontier Safeguards ZDR (beta), and HIPAA readiness.

Add this field to the tool definition to turn dynamic filtering off and stay eligible under all three:

```json
"allowed_callers": ["direct"]
```

Don't rely on an error to flag the omission. A request can succeed while using a feature that is outside your arrangement.